Star catalogs stored as plain text shrink well, and a telescope-planning app's developer is counting on that. The folder of observing instructions, scripts and catalogs meant for Claude takes up 44 MB on disk, while its zip archive is only 9 MB.

The archive is still too large to upload as a custom Agent Skill, which is a directory holding `SKILL.md` plus supporting scripts and resources. The Claude API requires the total upload to be under 30 MB, and it counts the uncompressed size. The figure that matters here is 44 MB, so stronger compression changes nothing. A zip archive is an accepted upload format, but it makes no room for extra content.

The fix is to measure the folder before zipping and to remove material, such as catalogs for rarely used sky regions, until all the files together come to less than 30 MB.